**Writing a deserializer for `mcp_tool_listing`. Fields?**

Three at the top level: `type`, `mcp_server_name` and a `tools` array. Every tool in the array has a `name`, a `description` and an `input_schema`.

```json
{
  "type": "mcp_tool_listing",
  "mcp_server_name": "example-mcp",
  "tools": [
    {
      "name": "echo",
      "description": "Returns the text it receives.",
      "input_schema": {
        "type": "object",
        "properties": { "text": { "type": "string" } },
        "required": ["text"]
      }
    }
  ]
}
```

Here `echo` takes an object with one required string, `text`. The block comes from Claude's MCP connector (beta) on the Messages API and records what a remote MCP server returned when asked for its tools. Expect it under the `mcp-client-2026-09-15` or `mcp-client-2026-11-21` header, at the start of the response, once per server asked.